**Claude Code Action: an overview**

Claude Code Action is a general-purpose Claude Code action built for GitHub pull requests (PRs) and issues. Its code is kept in the GitHub repository anthropics/claude-code-action and is licensed under the MIT License, with details in the repository's LICENSE file. The action has two broad jobs: answering questions and implementing code changes.

The README breaks those jobs into three kinds of work. As an interactive code assistant, Claude can answer questions about code, architecture and programming. As a reviewer, it analyzes the changes in a PR and suggests improvements. As an implementer, it can carry out simple fixes, refactoring and even new features. The action works through GitHub comments and PR reviews.

A feature called intelligent mode detection governs how the action runs. The action looks at the workflow context and picks the appropriate execution mode automatically, and this selection needs no configuration. Three situations are named:

1. responding to an @claude mention;
2. responding to an issue assignment;
3. executing an automation task that comes with an explicit prompt.

A single action therefore covers a developer who mentions @claude to ask how part of the architecture works, an issue that is assigned for handling, and a workflow that supplies its instructions in a prompt. In none of these cases does the workflow author have to choose the mode by hand.